**Q: I've run incident processes for years and want the exact transitions. What moves an incident between states in Anthropic's oncall-kit?**

The state diagram in the kit's ONBOARD.md, which applies to channels running the lifecycle sweep (a scheduled check of open incidents for abandonment), shows these transitions. An incident starts as `active` when a human declares it. It turns `stale` when it is quiet past the policy window, and goes back to `active` when a human posts an update. A human shipping a fix moves an `active` incident to `mitigated`, and it returns to `active` if the symptom comes back. The final state, `resolved`, has three entrances: a human confirms a `mitigated` incident is done, a human closes an `active` one, or a human closes a `stale` one.